**Design note: what a `Get*` grant reveals for vaults, webhooks, and memory stores**

On Claude Platform on AWS, AWS IAM actions prefixed `aws-external-anthropic` follow a `VerbNoun` convention, and `Get*` and `List*` wildcards form a read-only boundary. How much a reader sees inside that boundary differs by resource.

*Vaults keep secrets hidden.* `GetVault` lets a principal fetch a vault (`GET /v1/vaults/{id}`), list its credentials (`GET /v1/vaults/{id}/credentials`), and read one (`GET /v1/vaults/{id}/credentials/{id}`). None of these responses exposes a credential secret: secret fields can be written but are never returned by `GetVault`.

*Webhooks behave similarly.* `GetWebhook` authorizes `GET /v1/webhooks/{id}` and yields metadata alone. The signing secret is write-only and absent from that read. Regenerating it is a write, authorized by `RotateWebhookSecret` on `POST /v1/webhooks/{id}/regenerate_signing_secret`.

*Memory stores are readable in depth.* `GetMemoryStore` opens the store's metadata, all of its memories, and the history of memory versions:

```text
GET /v1/memory_stores/{id}
GET /v1/memory_stores/{id}/memories
GET /v1/memory_stores/{id}/memories/{id}
GET /v1/memory_stores/{id}/memory_versions
GET /v1/memory_stores/{id}/memory_versions/{id}
```

Three managed policies pick up `GetMemoryStore` through their `Get*` wildcards: `AnthropicReadOnlyAccess`, `AnthropicInferenceAccess`, and `AnthropicLimitedAccess`. Attaching one of them therefore carries memory read access along with it.

For policy design, a `Get*` grant means access to memories and their earlier versions, while vault credential secrets and webhook signing secrets stay out of the results of `GetVault` and `GetWebhook`.